A two-person startup wants to test its Claude Code plugin without paying for more model calls than necessary. Devon's plan is to write a Python script that inspects each result and to plug it in as a check.

That plan won't work with `claude plugin eval` (Claude Code v2.1.269 or later), because it has no custom-code graders. A grader is a pass/fail check on what Claude produced, and it must be one of six types. Four are computed from the transcript and files and cost nothing: `regex`, `tool_used`, `tool_order`, and `file_exists`. The other two, `llm` and `baseline`, call a judge model and add to the run's cost.

Devon can express most of the script's logic with the four free types. The eval runs themselves are still real model calls that count against the plan's usage or the API bill.